xlsx-author is a skill in the GL Reconciler plugin from the Claude marketplace that produces a .xlsx file on disk. It works headless, which means that it writes the file instead of driving a live Excel workbook. The plugin's listing says the skill is intended for managed-agent sessions in which no Office app is open.